The long-cost-tail case for a Claude orchestrator (a frontier model delegating routine work to cheaper workers) comes with a limit on its evidence. Anthropic's measurement, taken on an easy BrowseComp slice with earlier models, includes only problems that the delegated configuration got right in every run. Because of that selection, a team should measure this case on its own tasks first and record accuracy together with cost before adopting the orchestrator.